Suppose a trader impatient to start in a new market asks why the engineers won't just ship the link and fix bugs afterwards. The trading firm Optiver faced this tension when it looked at speeding up exchange connections, work it later gave to Claude Code. Delay had a real cost, because Optiver can't quote on an exchange until it is connected. A faulty connection carried a worse risk: an error can send unintended orders to market. Anthropic's case study on Optiver says that getting a connection right therefore mattered more than getting it live sooner. In a regulated, competitive market, safety and accuracy come first, so Optiver required any faster process to clear the same quality bar as the existing one.